**Must every `with client.beta.sessions.events.stream(...)` block send a message too, or can I open one purely to watch a Claude Managed Agents session?**

Both forms work in the Python SDK. A standalone block does nothing except iterate events:

```python
with client.beta.sessions.events.stream(session_id=session.id) as stream:
    for event in stream:
        ...
```

In the stream-first form, the `user.message` is posted inside the block, before iteration begins:

```python
with client.beta.sessions.events.stream(session_id=session.id) as stream:
    client.beta.sessions.events.send(
        session_id=session.id,
        events=[{"type": "user.message", "content": [{"type": "text", "text": "Review the auth module"}]}],
    )
    for event in stream:
        ...
```

Choose stream-first when you are sending the message, since a stream delivers only the events that occur after it opens. Either kind of stream can fail or end early, so reconnect until you read the status that ends the turn.